**Is `Yes` a valid switch?**

Reviewing a pull request, Chen notices that teammates wrote their on/off settings in different ways across the project's Claude Code skills. One `SKILL.md` file says `Yes`, another says `off`, and a third says `1`. He starts drafting a script to rewrite them all before something breaks.

The script isn't needed for correctness. Boolean fields in Claude Code skill frontmatter, the YAML block between `---` markers at the top of `SKILL.md`, accept `yes`, `no`, `on`, `off`, `1` and `0` in any letter case, in addition to `true` and `false`. This file is valid:

```yaml
---
description: Publish the package
disable-model-invocation: Yes
---
```

Values such as `ON` or `1` are accepted in that place as well. The flexibility covers values only: the field name itself must match exactly, or Claude Code ignores it without reporting an error.